Before passing her phone along to her brother, a nursing student named Adaeze is clearing off the apps she used during the semester. Claude is among them, and she wants to know the taps that remove it.

Claude for Android is uninstalled starting from the app on the device's screen:

1. Hold down on the Claude app until the menu options appear.
2. Click "App Info."
3. Select "Uninstall" from the next series of options.

One warning applies if Adaeze pays for Claude. Removing the app does not automatically cancel an active paid subscription. To end a Pro, Max, or Ultra subscription, she has to cancel it as a separate step, using the Claude Help Center instructions titled "Cancel your Pro, Max, or Ultra subscription on Claude for Android."